Before study records are destroyed in a trial under an FDA Investigational New Drug (IND) or Investigational Device Exemption (IDE) application, the sponsor of that application should agree to it. Any pharmaceutical company supplying unapproved products should be consulted too. More generally, a protocol should say whether destruction needs prior permission and who must give it. These points come from the "Study Records Retention" instructions (10.1.9.2) of the template carried by the clinical-trial-protocol skill in Anthropic's anthropics/healthcare repository.